A consultancy creates a Slack channel for every engagement, and an operations developer repeats the same Claude setup for each one. She wants the script that opens an engagement to do it.

The Claude Tag API fits. Claude Tag is Claude working as a teammate in Slack, and a Bundle is a named set of access, such as connectors and repositories, that Claude can use in a channel or workspace. An Enterprise Admin API key reaches the API through two scopes, or named permissions.

`write:claude_tag` allows setting up and removing channels, changing settings, and attaching and detaching Bundles. It also allows changing Bundles' instructions, repositories, plugins, credentials and domains. `read:claude_tag` reads Claude Tag's Slack settings and Bundles.

Her script can read the available Bundles, set up the channel, attach one, and remove the channel when the engagement ends. Reading plus changing requires both scopes.